A backend developer would rather write one dispatcher for browser tool calls than a separate parser for each action. She wants to know how much the calls have in common.

In the Claude API's beta Messages reference, four browser tool use blocks share one shape: `BetaBrowserHoldKeyToolUseBlock`, `BetaBrowserHoverToolUseBlock`, `BetaBrowserJavaScriptExecToolUseBlock` and `BetaBrowserKeyToolUseBlock`. Each has `type: "tool_use"`, an `id` string matching `^[a-zA-Z0-9_-]+$`, an action-specific `input`, a `name`, `toolset_name: "browser"` and an optional `caller`. The `name` is "hold_key", "hover", "javascript_exec" or "key" respectively.

Her dispatcher can check `toolset_name`, branch on `name`, and read `input` according to the action. Here is a hover block with an illustrative `id`:

```json
{
  "type": "tool_use",
  "id": "call_01",
  "name": "hover",
  "toolset_name": "browser",
  "input": {
    "target": { "type": "ref", "ref": "ref_7" }
  }
}
```